**Q: `ClaudeBedrockAccess` already exists in our account and I need to add a client ID for the Claude Office add-in. If I remember right, updating a trust policy overwrites the whole thing rather than merging?**

You remember correctly: `aws iam update-assume-role-policy` replaces the whole trust policy. When the role already exists during the claude-for-msft-365-install Bedrock setup, its trust policy's `aud` condition must list the client ID of the app the add-in signs in as. Start the edit from the current policy, which you can read with:

```bash
aws iam get-role --role-name ClaudeBedrockAccess --query Role.AssumeRolePolicyDocument
```

Add the missing client ID to the `aud` condition in that document, then submit the complete document with `aws iam update-assume-role-policy`.